call-prep is a skill in the Common Room plugin, a partner-built plugin in Anthropic's knowledge-work-plugins repository. It readies a seller for a customer or prospect call using Common Room signals, and afterwards it logs what came out of the call. Requests that trigger it include "prep me for my call with [company]", "what should I know before talking to [company]", "log my call with [company]" and "update Common Room after my meeting".